**Our cameras produce 2000x1500 stills, plus some 1920x1080 and 3840x2160 frames. At what sizes does Claude actually process them?**

That depends on the model's resolution tier. High-resolution means Claude 4.7 and later models, and standard means all others. The token figures are visual tokens, or 28×28-pixel patches.

| Input | Standard tier | High-resolution tier |
| --- | --- | --- |
| 1920x1080 px | 1456x819 px, 1,560 tokens | Not resized, 2,691 tokens |
| 2000x1500 px | 1269x952 px, 1,564 tokens | Not resized, 3,888 tokens |
| 3840x2160 px | 1456x819 px, 1,560 tokens | 2576x1449 px, 4,784 tokens |

A standard-tier model downsizes all three, and the 1920x1080 and 3840x2160 frames end up at identical dimensions. A high-resolution model shrinks only the 3840x2160 frame.